Adjusting the server while you test the console of self-hosted Claude Managed Agents is a two-step job: edit a configuration file, and then run `docker compose restart cma-server`. Which file depends on the stack. When the Docker Compose stack runs with the mock sign-in provider, a trial single sign-on service meant for throwaway data, leave `compose.config.yaml` alone and put the change in `compose.config.oidc.yaml`.